**A spreadsheet agent and a slide agent with the same sandbox needs**

Two agents in Claude Managed Agents might do different work, one producing spreadsheets and the other slide decks, yet need the same sandbox setup. They don't require separate sandbox definitions, because that config is reusable across agents. So before creating anything for the second agent, look through what already exists for a suitable match. The reusable piece is the environment.